**Can a batch include requests that use async tools? Submitting gave me no 400, so I figured it worked.**

The missing 400 doesn't mean success. Batch processing on Claude Platform doesn't support async tools. Inside a batch, a request that has the wait tool, or that has the `status` field on a `tool_result` block, ends with an `errored` result instead of a 400 error. You see the failure in that request's result.

Send any such request to the Messages API outside a batch. When you sort requests for batching, check for both triggers, since either one is enough: the wait tool, and a `status` field on any `tool_result` block.